**Claude's feedback on my case recommendation felt thin. Any way to get a deeper review?**

Let Claude think longer. When you want thorough feedback on a complex case recommendation, adjust Claude's thinking settings, which control how long it thinks, and do that before you ask for the review.

With more thinking, you get a deeper analysis of your logic and more nuanced suggestions. The order matters in practice: change the thinking settings first, then share the recommendation and request the detailed review.